**Where a `tdst_...` ID goes when listing workspaces**

An ID in the form `tdst_...` identifies a telemetry destination on the Claude API. To read the workspace list of that destination, put the ID in the URL path of the request `GET /v1/organizations/telemetry_destinations/{destination_id}/workspaces`. The slot that it fills is a string named `destination_id`, the one path parameter of the beta endpoint List Telemetry Destination Workspaces.